Luis is a new hire on a platform team, reading through a sample Claude Code plugin to learn how its pieces work. He understands the file that defines the sample command, but he wants to know what a person actually types to run it and where the input goes.

The example-command skill in the example-plugin of Anthropic's anthropics/claude-plugins-official repository is a user-invoked skill, so it is run as a slash command: a slash, the skill's name, and then the arguments. Its usage examples are:

```
/example-command my-argument
/example-command arg1 arg2
```

The first line passes one argument and the second passes two. That fits the hint in the skill's frontmatter, `argument-hint: <required-arg> [optional-arg]`, which shows one required argument and one optional argument. The word after the slash, `example-command`, is the skill's `name` and also the name of its directory under `skills/`.